Claude Platform on AWS can hold user profiles for two other platforms: Amazon Bedrock and Claude Models on Google Cloud (Google managed). For either one, you may create your user profiles in an organization on Claude Platform on AWS in place of an organization on the Claude API. The choice has a drawback. A user profile on Claude Platform on AWS has enforcement fields, and those fields don't always report restrictions or bans.